An admin screen for a harbor berth-scheduling product needs a dropdown in which operators pick the generation of sandbox that Claude uses for its calculations. The developer wants only up-to-date choices in it.

That sandbox is Claude Platform's code execution tool, and three versions are current, each building on the one before:

- `code_execution_20250825` supports Bash commands and file operations.
- `code_execution_20260120` adds REPL state persistence and programmatic tool calling, in which sandbox code calls your own tools.
- `code_execution_20260521` is the latest.

A fourth string, `code_execution_20250522`, is the legacy version and handles Python only, so it stays off the list. The chosen value goes into the tool's `type` field:

```json
{"type": "code_execution_20260521", "name": "code_execution"}
```

Claude Haiku 4.5 accepts all three, but it lacks those two additions, so the newer versions behave like `code_execution_20250825` on that model.